A blank conversation carrying an existing session ID was the silent result, before Claude Code v2.1.211, of attaching to one kind of stopped background session: one moved to the background from another conversation while its first response was still unfinished. Release v2.1.211 refused the attach instead, and agent view (`claude agents`, research preview) put the refusal in its footer when the row was opened there. The error text was `This session has no saved transcript`.